`ResourceLink`, the Model Context Protocol (MCP) content type for a resource the server can read, has three required fields in schema version 2026-07-28: `type: "resource_link"`, `name` and `uri`. Seven are optional: `icons`, `title`, `description`, `mimeType`, `annotations`, `size` and `_meta`. Every field except `type` is inherited from `Resource`.

```ts
interface ResourceLink {
  icons?: Icon[];
  name: string;
  title?: string;
  uri: string;
  description?: string;
  mimeType?: string;
  annotations?: Annotations;
  size?: number;
  _meta?: MetaObject;
  type: "resource_link";
}
```